An engineer is leaving a food-delivery company. Months ago she deployed the containers that let support staff reach a private order-lookup server from claude.ai. Her manager assumes that removing her account cancels whatever secrets she held.

That assumption is wrong for a Claude Enterprise MCP tunnel, the link to a private Model Context Protocol (MCP) server. A token keeps working after the departure of the person who created or deployed it. Offboarding needs these steps:

1. Replace any connect token that she handled. This is the token that `tunnel-client` uses to connect out to Anthropic.
2. Have an Owner (a member with the Owner or Primary Owner role) revoke any setup token that she handled.
3. Afterward, check the tunnel's certificate authorities (CAs). The setup token is what the `setup` component uses to add a CA to the tunnel.